`read:org_audit` differs from scopes such as `read:members` or `read:plugins` in that it spans several APIs instead of belonging to one. This Enterprise Admin API key scope is meant for security audits in Claude Enterprise and grants read access only. Creation is restricted too: the primary owner is the only person who can make a key holding it, so an organization owner who wants one has to ask the primary owner.